Hardware-bound credentials are what Anthropic's Zero Trust for AI Agents guide prescribes for production systems and sensitive internal tools. Credentials are bound to attested hardware so that stolen material cannot be exported from a compromised host, and this covers calls between production services as well as human-to-service calls. Wherever humans authenticate, phishing-resistant two-factor authentication (FIDO2 or passkeys) should be the default. SMS-based codes do not meet the guide's Foundation bar.